**What do the events, state and date values look like on an organization webhook?**

*I'm mocking the Claude API's Get Organization Webhook Endpoint response for tests. I had `enabled_events` down as one comma-separated string and the dates as Unix numbers, but I was guessing.*

Both guesses differ from the example response for this beta operation (`GET /v1/organizations/webhooks/{webhook_endpoint_id}` with `anthropic-beta: webhooks-2026-10-07`). There, `enabled_events` is an array of event names holding `"external_key.failed"`, `state` is the string `"disabled"`, and `created_at` and `updated_at` are timestamp strings. This excerpt shows those four fields:

```json
{
  "created_at": "2019-12-27T18:11:19.117Z",
  "enabled_events": [
    "external_key.failed"
  ],
  "state": "disabled",
  "updated_at": "2019-12-27T18:11:19.117Z"
}
```

These are example values, so the event name and state shown are not a complete list.